# A pairing session: who said yes to the refund?

Two engineers are reading logs from a billing agent on `claude-opus-5-6`. It uses async tools on the Claude Messages API, so `request_approval` is answered with `status: "running"` and the manager's decision follows later.

**Ines:** Claude called `issue_refund` two minutes before the manager replied. Is that a bug?

**Tomas:** It's something we have to plan for. Claude keeps working while a call runs, so it can reach a risky tool before the approval has passed. Our side should turn that call down until our own records show a pass.

**Ines:** Couldn't the system prompt tell it to wait for the result?

**Tomas:** That would leave the refund depending on Claude's reading of a tool result. For a refund, a deploy or a payment, the approval gets enforced in our code. That code is the main safeguard.

**Ines:** What does the tool look like, then?

**Tomas:** Its single input is the refund's ID. The function looks up the approval for that refund. When it finds none, it returns a result with `status: "failed"` and no money moves.

**Ines:** Here's another log. Claude asked the customer whether to proceed and ended its turn. A `user` message came next, and Claude called `issue_refund`. Our handler marked that as confirmed.

**Tomas:** Open the message.

**Ines:** It holds only a late `tool_result` from the invoice export.

**Tomas:** Then we wrote it, not the customer. After Claude ends its turn, we send finished results in a new `user` message. A message made only of late results approves nothing that Claude calls in its next response, so the handler shouldn't treat the role as consent.